What a user reads on an agent's status line is shorter than what Claude wrote. A supported model such as Claude Sonnet 5.5 writes a full note between tool calls, and the app receives a summarized form. Claude gets the full note again when the block that carried the summary is included in the next Messages API request. In a tool loop, add each response to `messages` whole, thinking blocks included, ahead of the `tool_result`. These blocks are progress updates, and their display setting is in beta under `thinking-display-updates-2026-08-18`.